A developer of a recipe-sharing site wants to try a few prompts from her terminal before writing any application code. So far she has been creating throwaway scripts for every experiment, then deleting them.

Anthropic's command-line tool, `ant`, sends requests to the Claude API straight from a shell, so no script is needed. One line installs it:

```bash
curl -fsSL https://platform.claude.com/install/ant.sh | sh
```

A message to Claude Opus 5.6 then goes out through the `ant messages create` command:

```bash
ant messages create \
  --model claude-opus-5-6 \
  --max-tokens 1024 \
  --message '{role: user, content: "Hello, Claude"}'
```

The `--model` flag takes the model ID, `--max-tokens` is set to 1024 here, and `--message` carries the role and content of her turn. To test a prompt about ingredient substitutions, she edits only the text in `content` and runs the command again.